**Q: My understanding is that the Brand Voice plugin's guideline command sorts the inputs by type and hands them off to specialized agents. Is that how it's built?**

Yes. The `/brand-voice:generate-guidelines` command in Tribe AI's Brand Voice plugin for Claude Cowork follows the instructions of the plugin's guideline-generation skill. The first step under that skill is to identify and classify every available source, which may be a discovery report from `/brand-voice:discover-brand`, documents or transcripts. The second step is to delegate to two agents, named document-analysis and conversation-analysis. That delegation happens "as needed", so the command does not require both agents on every run. The findings are then synthesized into a single set of guidelines.